`/commercial-legal:review-proposals` is the command that invokes the `review-proposals` skill in Anthropic's Commercial Counsel plugin (`commercial-legal`, in the anthropics/claude-for-legal repository). It needs no arguments, since the skill works from the pending proposals file. The skill's examples show the bare command and also show it running automatically once the playbook-monitor agent, which proposes playbook updates, has notified the user:

```
/commercial-legal:review-proposals
(runs automatically after playbook-monitor notifies you)
```